Every time someone on a mobile game studio's tools team edits the agent's playbooks for level validation, a second chore follows: uploading the changed skills again. The playbooks already sit in the studio's GitHub repository beside the game code, and the two copies keep drifting apart.

Claude Managed Agents, where a stored agent configuration runs in sessions that each get their own container, can load skills from the codebase instead of from an upload. Skills in a GitHub repository are discovered in the `.claude/skills` directory at the root of the repository:

```
<repository root>/
  .claude/
    skills/
```

Two details decide whether this works for the studio. The location is the root-level `.claude/skills` directory, so the playbooks belong there. Discovery happens at session start, so the files should be in place before the session is created with `POST /v1/sessions`.